"Which piece actually fetches the data?" Leila asks while reviewing a colleague's design for an AI writing application that draws on a newsroom's archive. The diagram has the application on one side, the archive program on the other, and an unlabeled box between them.

In the Model Context Protocol (MCP), that box is the MCP client. A client is a component with two jobs: it maintains a connection to an MCP server, and it obtains context from that server for the MCP host to use. Here the host is the writing application and the server is the archive program that provides context. The host creates the client, one for each server it connects to. Leila can label the box "MCP client", draw it inside the host, and show its dedicated connection to the archive server.